**Permissions and token count for a Linked billing back end**

To create user profiles, look up whether a customer is linked, and unlink customers, a back end in Claude Platform's Linked billing beta needs the scope that the operator service account's federation rule has by default. Access to the entire Admin API is what `org:admin` would add, so leave it off the rule. Expect to need two JWTs if the rule's audience is blank, because a blank audience usually doesn't match the app's **Expected audience**. The default scope to leave in place is `workspace:developer`.